The Zoom plugin's Cobrowse "Two Roles Pattern" guide describes the objects that most real Zoom Cobrowse implementations create and the order in which they create them:

1. A customer session record, kept server-side.
2. A customer token, with `role_type=1`.
3. An agent token, with `role_type=2`.

Here `role_type` is the value that separates Cobrowse's two roles, with 1 for the customer session and 2 for the agent session. The guide presents this sequence as what happens "in most real implementations".